**Fan-out plus adversarial verification**

Fan-out plus adversarial verification is a pattern for Claude Code dynamic workflows with four steps: extract the claims, verify them in parallel, challenge the verdicts with skeptic agents, and compile the results. It works on any claims-versus-sources problem, including reports, marketing copy, and documentation. The structure also carries over to content migrations, triage queues, and problems that rank many things by judgment.